**Wingify plugin for Claude: which tools pull reports and look things up?**

Five tools in the Wingify plugin for Claude handle campaign reporting and lookups. Reports come from `fetch_campaign_report_tool` and, for data broken down by day, `fetch_campaign_daywise_data_report_tool`. An overview of campaigns comes from `get_campaigns_overview_tool`, and `get_campaign_variation_code_tool` retrieves a campaign's variation code. Account information is available through `get_account_details_tool`. The two report tools begin with `fetch_`, while the three lookup tools begin with `get_`. Wingify's marketplace listing describes the plugin as helping teams analyze experimentation performance, review behavior insights and manage testing campaigns directly from Claude.